`ncr-writeup`, a skill in Anthropic's Claude for Manufacturing plugin, addresses five containment locations in every NCR (nonconformance report): `installed_at_customer`, `at_customer`, `in_transit`, `wip_at_machine` and `finished_goods`. The list is ordered by urgency, which is roughly the reverse of how easy each location is to reach. All five appear even when the quantity is zero, because an omitted location reads as "no parts there" rather than "nobody has checked."